# Compaction blocks in the Claude beta Messages API

The Messages API (POST `/v1/messages`) handles multi-turn conversations statelessly, so the caller supplies the earlier turns in `messages` on each request. In the beta version of the API, one of the content blocks that can appear in that history is the compaction block, identified by `type: "compaction"`. It stands in for previous context by carrying a summary of it.

## The round trip

A compaction block comes from a response. The caller should copy it into subsequent requests, which is how context is maintained across compaction boundaries. Copying a block from a response into a later request is called round-tripping.

## What the block carries

- `content` is the summary of the previously compacted content. It is a string, or null if compaction failed.
- `encrypted_content` is opaque metadata from the prior compaction. It goes back verbatim.
- `signature` is the block's signature as returned, and it also goes back verbatim.
- `tool_changes` records how the available tools changed during the compacted range. It is an array of `tool_addition` and `tool_removal` entries that lead from the request's `tools` to the tool set in effect at the end of that range. The caller sends it back unchanged with the block.
- `cache_control` is also accepted.

Every one of these fields is optional and may be null. Only `type` is required.

## Failed compactions

Null and the empty string mean different things for `content`. A null value marks a compaction that failed, and the server treats such a block as a no-op. An empty string is not allowed, so a client should never substitute `""` for a missing summary.